**What happens when I leave out both `mount_path` and `checkout` on a GitHub resource in Claude Managed Agents? I'm guessing it grabs `main` and puts it straight in `/workspace`.**

Both guesses are slightly off. With `checkout` omitted, Claude Managed Agents (beta) checks out the repository's default branch, whatever that branch is called. With `mount_path` omitted, the clone goes into `/workspace/<repo-name>`, a folder named after the repo. Take this `github_repository` resource:

```python
{
    "type": "github_repository",
    "url": "https://github.com/org/backend",
}
```

It places the default branch of `org/backend` in `/workspace/backend`. To choose a different location, set `mount_path` to a directory under `/workspace`, such as `"/workspace/repo"`. Java and PHP call that field `mountPath`, and C# and Go call it `MountPath`.